**Q: My colleague at another company says their Claude Enterprise plan has no usage limits, but our people hit limits. Are there two kinds of Enterprise plan?**

There is more than one, and your company may be on an older version. Some Claude Enterprise organizations still have seat-based Enterprise plans, in which seats come in two types, Standard and Premium, and each seat carries its own usage limit. Your colleague is most likely describing the current usage-based Enterprise model, where the seat fee buys access to the platform and consumption is charged separately at API rates. The Standard and Premium arrangement is the older one, and an organization that has it will not be able to keep that billing model beyond its next contract renewal.